The `individual` type in the Claude Console identifies a sign-in connection, a lasting link between an OAuth app and one user's Claude account in the beta for signing in with Claude. When a sign-in requests only sign-in scopes, the user owns that connection and no organization does. Each user can have at most one with a given app. An organization that linked the app for billing is a different case and is managed as a linked customer.